A backend engineer named Tomasz has a small Python service that hands Claude a task, lets it call a few tools, and collects the result. He writes every instruction into the request itself and wants no built-in personality getting in the way.

With the Claude Agent SDK he can simply omit `system_prompt` from `ClaudeAgentOptions` (the TypeScript equivalent is leaving out `systemPrompt`). The SDK then falls back to its minimal default system prompt, which supports tool calling and nothing else. That default is meant for a thin tool-calling loop with no agent persona, where all behavior comes from the user prompt.

One consequence matters for Tomasz: the minimal default leaves out the rest of what the `claude_code` preset (the prompt used by the Claude Code CLI) contains, and that includes its security and safety instructions. Omitting the option does not give him those rules.